**Q: Where do I see Zoom webhook logs?**

Look in the Zoom Marketplace portal. According to the webhooks subscriptions reference in the Zoom plugin, which lives at `partner-built/zoom-plugin` in Anthropic's knowledge-work-plugins repository, the path is App → Webhooks → Logs. The reference lists checking these logs among its points on testing webhooks, alongside exposing a local endpoint with ngrok and validating signature handling before going live. Note that this is a different place from where subscriptions are configured in the portal, which the same reference gives as Feature → Event Subscriptions inside your app.